A car dealership group's ingestion pipeline crashes whenever its Word parser receives certain attachments from claude.ai chats. The metadata names a Word document, and so does the response header, but the parser rejects the content.

With the Compliance API for Claude Enterprise, three labels can still describe the format the user uploaded after claude.ai has stored the document as extracted text: the file name, the `mime_type` field and the `Content-Type` header. None of them is a dependable switch for choosing a parser. The pipeline should inspect the returned bytes, identify the format from them, and send extracted text down a text path.

The `size_bytes` and `md5` fields work the other way. They describe the stored content, not the upload, so they are suited to checking the download but won't necessarily match the copy on a salesperson's computer.